An `ask` call, meaning an `agent.custom_tool_use` event with `evaluated_permission` `ask`, holds up a Claude Managed Agents (beta) event loop that processes one call at a time. Until the person decides, other tool calls wait. The call being considered can also close during that time, for example after an interrupt or when the server archives the thread that made it. Such a loop doesn't check for this and still runs the tool once the call is approved.